A config generator in a plant-nursery stock checker writes empty braces for some browsing abilities and skips others entirely. A new hire wonders whether those two cases behave differently, and what to do with a request for an ability that the team turned off.

For a client toolset on the Messages API, such as `browser_toolset_20260801` or `computer_toolset_20260801`, the `configs` object adjusts individual member tools. A member left out keeps its defaults. An absent value, `{}` and a restated default are equivalent, so the generator's inconsistency changes nothing.

Disabling is different:

```json
{
  "type": "browser_toolset_20260801",
  "configs": { "javascript_exec": { "enabled": false } }
}
```

Here `javascript_exec` is removed from the tools Claude receives. The handler still needs a branch for it: if Claude names the disabled member anyway, the application returns an error `tool_result`.